**How a generative AI model produces an answer**

When someone asks a generative AI model a question, the response is assembled one word after another, with each addition guided by what usually comes next. This word-by-word writing process sits at the center of how generative AI works. Claude Academy, in its course AI Capabilities and Limitations, names the process Next Token Prediction and teaches it as the core mechanism behind generated text.